`invalid_grant` is the refresh error that ends the use of a refresh token in signing in with Claude, a Beta Service. It means that the token has expired or is no longer valid, and the app has to sign the person in again. One way to meet it is to retry a refresh that got no response: if the earlier request did complete, the retried token has already been replaced and `invalid_grant` comes back.